A data platform lead gave Claude BigQuery access in her team's Slack channel and left the default safeguard against creating new keys and tokens switched on. She assumes it covers every way Claude can talk to Google.

It leaves a gap. In Claude Tag's federated agent access, a Google Cloud connection has a setting called **Block requests that mint new credentials**, which is on by default and best effort. Some Google APIs also serve a Model Context Protocol (MCP) endpoint, such as `https://bigquery.googleapis.com/mcp`, and the block doesn't check which tool Claude calls there. Unless the block refuses the entire service, Claude can call any tool that IAM allows, including tools that create or read credentials or run commands.

She should restrict those endpoints separately, using three controls together: withhold the `mcp.tools.call` permission in IAM, list specific **Allowed hosts**, and set **Path prefixes** to REST paths.